**I already know which brands I care about. Does the Cafeteria connector only give numbers, or can I read what respondents said and compare the brands?**

You get both numbers and respondents' own words. The Cafeteria connector for Claude can analyze brands or topics that you name and set the results side by side. For each one it reports the mention count, the number of unique respondents, and breakdowns by age, gender and state. It also supplies sample verbatim responses, meaning answers quoted as the young consumers gave them in Cafeteria's research. These are samples for each brand or topic, drawn from the responses your organization has access to.